`plugins` and `repositories`, two beta sub-resources of `client.beta.organization.claude_tag.bundles` in the Anthropic Python SDK, offer exactly two methods each: `retrieve` and `update`. Both methods identify their subject by the Claude Tag bundle's `bundle_id`, and neither accepts an ID for an individual plugin or repository. The methods `create`, `list` and `delete` do not exist on these two sub-resources. Their complete surface, given an SDK `client` and a `params` dictionary, fits in four calls:

```python
bundles = client.beta.organization.claude_tag.bundles

bundles.plugins.retrieve(bundle_id)
bundles.plugins.update(bundle_id, **params)
bundles.repositories.retrieve(bundle_id)
bundles.repositories.update(bundle_id, **params)
```